**What "Start chat" lets Claude do for an invited person**

"Start chat," the button at the top of a Claude Docs doc or Claude Sheets sheet, brings Claude in on behalf of someone who was invited by email (beta). Claude's reach is tied to that person's access level, such as Viewer, Commenter, or Editor. It can do some of what that access allows, which may be less than everything the person can do directly. Whatever Claude reads from the doc or sheet becomes part of a chat in the invited person's own account.